**Forcing a fresh login on every MCP Inspector run**

Priya is rewriting the consent screen for her MCP server and has to walk through the whole sign-in again after each change. Since the MCP Inspector remembers her tokens, she has been clearing them by hand before every test.

The environment variable `MCP_INSPECTOR_PERSIST_TOKENS` removes that chore. It limits which acquired tokens the Inspector keeps:

| Value | Effect |
| - | - |
| `all` | The default |
| `access` | No refresh tokens are kept |
| `none` | Re-authorize every run |

For her case the right value is `none`:

```
export MCP_INSPECTOR_PERSIST_TOKENS=none
```

Each run then goes through authorization again. A colleague who wants access tokens remembered but no refresh tokens saved would choose `access`. Tokens that are kept go to the Inspector's secret store, which is the OS keychain when one is reachable, and not to `oauth.json`.